**Starting Claude Code's background processes through a company launcher**

When a company wants the background processes of Claude Code to go through its own corporate launcher, the setting to use is `processWrapper`, which covers macOS and Linux machines. An organization can deploy it in managed settings, or a person can place it in their user file, `~/.claude/settings.json`. Those are the only two locations, so a project or local settings file cannot set it.